**Q: We wrote our agent loop a while ago for older models. Can Claude Code tell us what's outdated in it?**

Use `/claude-api harness-audit`, which Claude Code 2.1.335 added on December 3, 2026. It finds agent harness code (the code that surrounds and drives the model) written for older models and proposes fixes as a diff. It looks at loop limits, sub-agents, context management, injected reminders and session-start code.

For your prompts, the same release improved `/claude-api prompt-audit`. That command began flagging broad ask-first rules, always-delegate instructions and "treat earlier answers as done" lines, while keeping stop-early guidance that the model needs.

```
/claude-api harness-audit
/claude-api prompt-audit
```